Message threads on Claude Platform aren't eligible for zero data retention (ZDR), and that affects async tools used with them. Async tools let an application leave a slow Messages API tool call running and send the result later. On a message thread, the thread's own retention applies to the whole conversation. Running calls, meaning async calls whose final result hasn't arrived yet, are part of that conversation and fall under the same retention.